**I picked Haiku 5.5 because it's the quick one, so I figured it just answers without any thinking step. True?**

No. Claude Haiku 5.5 (`claude-haiku-5-5`) has adaptive thinking turned on by default. Adaptive thinking means the model itself determines when to think and how much thinking a request gets, so you aren't setting a manual token budget for it. Your control is the `effort` parameter, which steers thinking depth and defaults to `medium` for this model on the Claude API. It's relevant to your speed goal: Claude Haiku 5.5 is rated Fastest in the current lineup, but actual latency depends on thinking effort as well as on prompt length and output length.